Project leads at a surveying company get a monthly spreadsheet of documents added to Claude, and an assistant has been matching IDs to names by asking colleagues. The developer wants to automate that step.

Names and titles come from the Compliance API's metadata endpoints for files and artifacts, since Activity Feed entries do not include them. Take the ID from the activity, which has the form `claude_file_*`, `claude_proj_doc_*` or `claude_artifact_version_*`, and pass it to the metadata endpoint that matches its kind. The call needs a Compliance Access Key with the `read:compliance_user_data` scope, a different scope from the `read:compliance_activities` that reads the feed.

Two cases have no answer: the file, document or artifact has been deleted, or the activity contains no such ID. Because deletion ends the lookup, resolve names soon after collecting events rather than at month's end, and keep a fallback label.